Tired of copying approved alarm definitions by hand, a database administrator named Oren asks whether the assistant could add them directly without being able to disable anything that already exists.

The oncall-kit repository from Anthropic offers this as the alert-editor extension, an opt-in choice in Phase 2 (Interview) of the `oncall-setup` skill. It uses a separate write credential to the alerting tool and is additive-only. Claude may create a new rule after explicit per-rule approval in the channel. It may never modify, delete or silence an existing rule, and it logs every write to `lessons.md`. Opting in is recorded in `ONCALL.md` and in the access posture of `STACK.md`.

Claude is to present the trade honestly: the extension saves a paste, while the default (Claude drafts, a human installs) keeps "no write credentials to monitored systems" true without asterisks.